# Briefing: how retention shows up as 404s in the Claude Compliance API

Retention removes content without any call from your code, and the Compliance API reveals the result differently for projects and for local sessions (sessions that ran on users' machines).

## Projects

A missing project produces a 404 `not_found_error`. The project detail, attachments and collaborators endpoints word it as `No project is found with the provided id.`, while `DELETE /v1/compliance/apps/projects/{project_id}` says `No project found with provided id, or it has already been deleted.`

The usual way to explain the error is the Activity Feed, the API's record of events, which keeps showing lifecycle events such as `claude_project_created` and `claude_project_deleted` after the project itself has disappeared. Retention leaves a gap in that trail: a project removed by the organization's retention policy never gets a `claude_project_deleted` activity.

A creation event with no deletion event does not prove that retention acted, though. The API doesn't return every project in the new projects experience, so a project that still exists can draw either 404 message.

## Local sessions

After all of a session's activity has passed the retention period that applies to the organization that ran it, two reads start to return 404 `Local session not found.`:

- `GET /v1/compliance/apps/sessions/local/{session_id}`
- `GET /v1/compliance/apps/sessions/local/{session_id}/messages`

Here the check is a list call, `GET /v1/compliance/apps/sessions/local`. An ID that has dropped off the list either aged out or is no longer in an organization the key can read. Its transcript cannot be retrieved in either case, and the ID should be taken out of the work queue.

Remote sessions, which run in the cloud, have their own list at `GET /v1/compliance/apps/sessions/remote`, where each session's `status` can be confirmed too. Absence from that list means the session was deleted and its transcript is not retrievable.